**Review comments on a certificate script for a manual MCP tunnel**

The pull request adds a shell script that creates the CA and server certificate for MCP tunnels on Claude Platform (research preview), deployed by Helm without programmatic access. The build host runs OpenSSL 1.1.1. Three changes are requested.

**1. The CA relies on `openssl.cnf` for its extensions.** Those defaults differ among distributions. Name the extensions explicitly so the self-signed CA satisfies the tunnel certificate requirements on any host:

```bash
openssl req -x509 -newkey rsa:2048 -nodes \
  -keyout data/ca.key -out data/ca.crt \
  -days 3650 -subj "/CN=mcp-tunnel-ca" \
  -addext "basicConstraints=critical,CA:TRUE" \
  -addext "keyUsage=critical,keyCertSign,cRLSign" \
  -addext "subjectKeyIdentifier=hash"
```

**2. The signing step uses `-copy_extensions`.** That option needs OpenSSL 3.0 or newer. Write the extensions to a file and pass `-extfile`, which also works on 1.1.x. The file needs the wildcard SAN that the tunnel requires, along with the authority key identifier and the `serverAuth` usage:

```bash
cat > data/tls.ext <<EOF
subjectAltName = DNS:${TUNNEL_DOMAIN},DNS:*.${TUNNEL_DOMAIN}
authorityKeyIdentifier = keyid,issuer
extendedKeyUsage = serverAuth
EOF

openssl req -newkey rsa:2048 -nodes \
  -keyout data/tls.key -out /tmp/server.csr \
  -subj "/CN=${TUNNEL_DOMAIN}"
openssl x509 -req -in /tmp/server.csr \
  -CA data/ca.crt -CAkey data/ca.key -CAcreateserial \
  -out data/tls.crt -days 90 \
  -extfile data/tls.ext
```

**3. The last line deletes `data/ca.key`.** Remove that line. The server certificate above lasts 90 days, manual mode has no cert-renew CronJob, and the CA key is what signs the replacement. Move the key to a durable, secure location. Please also add a reminder that `data/ca.crt` has to be registered in the Claude Console.